Before a contract negotiation, a board meeting or a compliance review, an in-house legal team can have a structured briefing prepared by the Legal plugin for Claude. The action items that come out of such a meeting are tracked as well. Both jobs, for meetings that have legal relevance, belong to the skill called `meeting-briefing`.